**What a session resource lookup can hand back**

Code that fetches one resource from a Managed Agents session has three possible response types to handle. A GitHub repository comes back as `BetaManagedAgentsGitHubRepositoryResource`, a file as `BetaManagedAgentsFileResource`, and a memory store as `BetaManagedAgentsMemoryStoreResource`. These three objects are the listed return types of the Claude API's Get Session Resource endpoint, which is in beta.